**Replaying a failed job yields fewer messages**

Three days after an outage, an engineer at a crew-scheduling software company replays his dead-letter queue. One job was halfway through a transcript and now fails with a 400 `invalid_request_error`:

```text
The page cursor has expired. Restart the walk without a page parameter; results will reflect the current retention boundary.
```

This response comes from the Claude Compliance API endpoint for local session messages (sessions run on users' machines). Its cursors last 24 hours from the start of the walk, meaning one pass through the pages, so resending the saved value cannot work. The job has to begin again with no `page` parameter:

```text
GET /v1/compliance/apps/sessions/local/{session_id}/messages
```

The second pass may not match the first. It uses the retention boundary in effect when it starts, so messages that aged out of the retention period during those three days are no longer returned.